**Q: Weird one. I printed the last message of my Messages API request, and the async tool's late result is block zero. How can Claude's API claim something comes before it?**

Print the message above it as well. If that one is also a `user` message and holds text or an image, it is the cause of `` `tool_result` blocks must come before other content ``. The API merges consecutive `user` messages, which places the earlier message's content ahead of your late result (the follow-up `tool_result` for a call that first got a running result).

```text
As sent:    user: [text]   user: [tool_result]
As merged:  user: [text, tool_result]
```

The merged form violates the ordering rule, so you get the 400 even though the result leads its own message. Move the earlier content after the results, or drop it.